**An empty reasoning pane in a chess coach**

A chess-coaching site shows the reasoning of claude-opus-5-5 in a side pane. After a refusal partway through a game analysis, the site has a fallback model continue the answer. The request still enables thinking, yet nothing new appears in the pane.

This is how continuation works in fallback credit, the Claude Platform beta in which a retry redeems the token from a refusal. Thinking stays on for a continued response in one case only: the refused partial output ended with a server or MCP tool result. The analysis stopped in the middle of a paragraph, so the fallback model resumes the text directly.

Nothing in the retry needs fixing. The site can hide the pane for such replies, and check the last block of the partial output to predict whether thinking stays on.